Tier shortcuts like opus and sonnet could point at canonical model names that a provider may not route on third-party (3P) deployments of Claude Desktop. Version v1.13576.0, dated 2026-06-16, offered a way to send those shortcuts to the deployment's own configured model IDs: mark every configured model with the Claude tier it stands in for. The additions that support this tagging, placed on managed `inferenceModels` entries, are `anthropicFamilyTier` and `isFamilyDefault`.